# How to Request Structured Output in the Anthropic Python SDK v1

Structured output constrains Claude's reply to a schema. In v1 of the Anthropic Python SDK, one rule sorts the two ways of asking for it: schema dicts go in `output_config`, and classes go in `output_format=`. In the examples, `Order` is a model class of your own that provides `model_json_schema()`.

**Step 1: update the plain beta methods.** `beta.messages.create()`, `beta.messages.count_tokens()` and batch request params lost their `output_format` parameter. Nest the schema under `output_config` instead:

```python
client.beta.messages.create(
    ...,
    output_config={"format": {"type": "json_schema", "schema": Order.model_json_schema()}},
)
```

**Step 2: consider the parsing helper.** If you want the schema built and the result parsed for you, hand the class to `parse()`:

```python
client.beta.messages.parse(..., output_format=Order)
```

**Step 3: check what your helpers receive.** Six helpers keep `output_format=`: `messages.parse()`, `messages.stream()`, `messages.count_tokens()`, `beta.messages.parse()`, `beta.messages.stream()` and `beta.messages.tool_runner()`. All of them accept a type only. In 0.x, `messages.stream()`, `messages.count_tokens()` and `beta.messages.stream()` also took a raw schema dict there and forwarded it as `output_config.format`. That form now raises a `TypeError`, so move such dicts to `output_config={"format": {...}}`.

**Step 4: keep the class form where you already have it.** Passing a class to `beta.messages.parse()`, `beta.messages.stream()` or `beta.messages.tool_runner()` used to emit a `DeprecationWarning`. Version 1 removed the warning, because a class is the only form those three helpers take for `output_format=`.